Issues that block users should be fixed before anything that is merely polish, and an audit should begin with contrast and keyboard checks. The reason given for that starting point is that those two checks "catch the most common and impactful issues." Both pieces of advice appear among the tips of accessibility-review, the WCAG 2.1 AA audit skill of the Design plugin in Anthropic's knowledge-work-plugins repository.